To package the tasks that lawyers run most, Anthropic organized its legal offering for Claude by role, with one plugin per legal role and 12 in total. Beneath them is a layer of more than 20 MCP connectors, which link Claude to the software legal teams already use. The Claude changelog calls the 12 role-based packages practice-area plugins.